Removing or replacing a protected resource with the beta `anthropics/anthropic` Terraform provider takes two steps. An apply of its own first turns protection off, and only a later run can destroy or replace the resource. Until then the operation fails. The setting responsible is `deletion_protection`, which is on by default. Don't count on it for every resource, because not every type in the provider has it.